A sports-statistics site wants an automated pipeline to produce match recaps with Claude overnight. On their laptops, the developers signed in by clicking through a browser window, but nobody will be sitting at the pipeline to click anything. They ask whether the terminal tool accepts some other proof of identity.

It does. In `ant`, Anthropic's CLI for the Claude API, the command `ant auth login` runs a browser-based OAuth flow against the Claude Console, and it is only one of the ways to authenticate. The other options include:

- an API key
- Workload Identity Federation
- Google Cloud credentials, for Claude Models on Google Cloud (Anthropic managed)

The team can keep `ant auth login` on the laptops and pick another option for the pipeline. Google Cloud credentials apply if they use Claude Models on Google Cloud (Anthropic managed).